**`credential_limit_exceeded` in the Claude Tag API**

`credential_limit_exceeded` is a credential error code in the Claude Tag API, a beta available only to Claude Enterprise organizations. It comes with HTTP status `400` and this message:

```text
the bundle holds as many credentials as it can
```

The code means that the Bundle named in the request is already at its credential limit. A Bundle holds items such as credentials, domain entries and plugins. There are two fixes: delete one of the Bundle's credentials before trying again, or use another Bundle.